Project Glasswing, Anthropic's program that gave Claude Mythos models to a small group of organizations securing critical software, also supported open-source security. Anthropic reported on August 21, 2026 that through the project it made $4M in direct donations to open-source security organizations and provided credits to the open-source security foundations in the program. It also helped scan and patch widely used projects and supported coordinated vulnerability-fixing efforts like Akrites and Gold Eagle.